In a very long Claude Messages API conversation, a lone edit buried far down the `messages` list may not be pinpointed when a developer asks why the prompt cache missed. Cache diagnostics might answer with a `cache_miss_reason` of type `unavailable` and no exact divergence point. This limit on how deep the feature can locate a difference is called the comparison horizon.